A cost dashboard that separates extended thinking from the rest of a response's billed output tokens needs a count from the Claude Messages API. One became available on May 27, 2026, with no beta header required. If the dashboard consumes a stream, it should read the final `message_delta` event, because no other event carried the breakdown. The count was reported at the path `usage.output_tokens_details.thinking_tokens`.